**Questions nonprofit staff ask about learning Claude**

*I am not confident with Claude yet. Where do I begin?*
Claude Academy's "Claude for nonprofits" collection includes the "Claude for nonprofits partnership guide for all users." You work through it at your own pace. It is meant to build staff confidence with Claude and to help you discover practical applications for your role.

*Is there something that teaches AI skills for nonprofit work specifically?*
Yes. "AI Fluency for nonprofits," also on Claude Academy, develops practical AI collaboration skills for nonprofit work.

*What is the 4D Framework it uses?*
The four Ds are Delegation, Description, Discernment and Diligence.

*Which kinds of work does AI Fluency for nonprofits cover?*
Research, writing and data analysis are all included, along with AI adoption across a whole organization. It treats these topics with attention to staying true to your mission and values.

*Are there webinars?*
Four nonprofit webinars are hosted on claude.com:

- "Claude for nonprofits: a staff guide to making Claude useful on day one"
- "Claude for nonprofits: moving your workflow beyond chat"
- "Claude for nonprofits: an admin's guide to data handling and AI policy"
- "Claude IT setup for nonprofits"

By their titles, the first is addressed to staff and the third to admins, while the fourth deals with IT setup.